At a theater-ticketing nonprofit, volunteers' scripts and a few scheduled jobs all call Claude. The lone developer asks around in chat to learn who calls it most often, and nobody knows.

The beta Usage and Cost Analytics API records this as the `actor`: the identity a request is attributed to, such as a user, a service account, or the API key itself. Group by it and rank by request count in Python:

```python
client = anthropic.Anthropic()

rows = client.beta.organization.analytics.usage.list(
    starting_at="2026-09-01T00:00:00Z",
    ending_at="2026-10-01T00:00:00Z",
    group_by=["actor"],
    order_by="requests",
    limit=25,
)

for row in rows:
    print(f"{row.group.actor}: {row.usage.requests}")
```

The busiest actors print first. `limit=25` sets only the page size, since the SDK fetches remaining pages as the loop reads. A Claude Console organization authenticates with an Admin API credential; a Claude Enterprise organization uses a `read:analytics` key.